**Q: I'm new to our security team and inherited some machines with the Claude Science desktop app on them. Where does its analysis code actually execute, and can one monitoring approach cover all our machines?**

A: The Claude Science desktop app runs analysis code inside a local sandbox on the member's own computer. How that sandbox looks to endpoint detection and response (EDR) tools depends on the operating system, so consider each platform separately. On macOS, the sandboxed processes are ordinary child processes that host-level EDR can see. On Windows, they run inside a Windows AppContainer under the member's account. On Linux, they run in a separate PID namespace, and host-level EDR won't see them as ordinary children of the app.

This standalone app has closed: access ended December 16, 2026 (January 8, 2027 for Enterprise), and Claude Science is now in Claude.